**One `user` message for all results, and no held wait call**

A single `user` message can carry several kinds of async tool results in the Claude Messages API while a server tool or MCP connector call is unfinished. It answers the response's `tool_use` blocks, possibly with a running result (call in progress) as a first result, and it can add late results for calls made earlier. A call to the wait tool must not be held in this situation. These rules cover responses whose `stop_reason` is `tool_use`.